A round's entry on a hillclimb results page beyond `report.html` has two parts: the first line of that round's `change.md` and the round's diff. A round is one step of changing a Claude app and rescoring it against the eval, and `change.md` is the file that describes the change. The same file also bounds quotation, since the page may reproduce transcript lines only where `change.md` already quotes them.